An online furniture store tags thousands of product listings every night using the Claude API. Each request repeats the same long style guide, and nobody needs the results until morning. The developer assumes she must pick a single cost-saving feature and is building a spreadsheet to choose.

She can use two at once. The Batch API is the discounted option for tasks that aren't time-sensitive, which describes the overnight run. Prompt caching reduces costs for repeated context, which describes the style guide. On the Claude API these discounts stack: submitting the listings through the Batch API while caching the shared guide gives significant savings compared with standard API calls. Her estimate should use her model's own cache read price, because that price differs by model. The combination isn't available in Claude Managed Agents sessions, which have no batch mode, although prompt caching multipliers do apply there.